**The EFS project: one kind of traffic only**

The EFS project is the Google Cloud project where a platform has turned on Enterprise Frontier Safeguards (EFS), a beta feature that Google Cloud labels Preview, for Claude Models on Google Cloud (Google managed). It is meant only for end customers who have EFS. For models that EFS covers, the project turns away every request that names no active user profile. The platform therefore keeps separate projects for its own calls to Claude and for end customers who don't have EFS.